Because customers search for what appears on their screen rather than for its underlying cause, a troubleshooting article should lead with symptoms. It should then give more than one solution when it can, putting the likeliest fix at the top, and keep its account of a complex root cause simple for the customer. A "Still having issues?" section should direct anyone still stuck to support. These practices are set out in `/kb-article`, the skill that drafts knowledge base articles in Anthropic's customer-support plugin, published in the knowledge-work-plugins repository.